A developer has nine Slack tools in a Claude API catalog, named with no common pattern, and wants one query to match them all. Renaming them so that each begins with `slack_` does this, and `github_` plays the same role for GitHub tools. The prefix can stand for a service or for a resource. This practice is consistent namespacing, a recommended optimization for the tool search tool that Claude uses to discover tools on demand.